A code reviewer at a property management firm spotted two doubts in a junior colleague's Python pull request. The tenant assistant, which uses tools with Claude on Amazon Bedrock, saved only the text of Claude's replies, and a comment asked which role the tool output belongs to.

In a multi-turn tool use loop, all parts of Claude's response go into the history as an assistant message, and this happens before the stop reason is checked. Tool results then travel back to Claude as a user message. With the team's own helpers, where `result` is the dictionary returned by their `chat` function, the body of the loop follows this order:

```python
add_assistant_message(messages, result["parts"])

if result["stop_reason"] != "tool_use":
    break

tool_result_parts = run_tools(result["parts"])
add_user_message(messages, tool_result_parts)
```

Because the append comes first, Claude's final answer is stored too, even though the loop exits right after it.